**Recording a co-browsing session on a Salesforce case**

A support team that tracks cases in Salesforce can store the details of each Zoom Cobrowse session on the case itself. Four custom fields hold them: `Cobrowse_Session_Date__c` takes the current date, while `Cobrowse_PIN__c`, `Agent_Id__c` and `Session_Duration__c` take values from the session data. All four are written in one call:

```javascript
await salesforce.cases.update(caseId, {
  Cobrowse_Session_Date__c: new Date(),
  Cobrowse_PIN__c: sessionData.pin,
  Agent_Id__c: sessionData.agentId,
  Session_Duration__c: sessionData.duration
});
```

The customer support co-browsing guide in the partner-built Zoom plugin (anthropics/knowledge-work-plugins on GitHub) wraps this call in an async function named `logToSalesforce(caseId, sessionData)`.